**Who does what: Anthropic's side and yours**

Organization webhooks (beta, Claude API) divide the work of noticing a problem between Anthropic and the organization that registers an endpoint.

**Anthropic switches off endpoints, and you switch them back on.** An endpoint is disabled automatically if it answers with a `3xx` redirect, if its URL resolves to a non-public IP address, or if deliveries to it keep failing. Sending `"state": "enabled"` in an update request restores it. The events skipped in between are never sent.

**Anthropic stays silent about gaps, and you look for them.** No message tells you about a dropped event, a disabled endpoint, or an event skipped while disabled. Each catch-up therefore opens by confirming that `state` is `enabled` and continues with the resources behind every event group that you use.

**Anthropic checks buckets daily, and you read the results.** For customer-owned storage, list your buckets and inspect the ones that the daily check covers. A `status.healthy` of `false` calls for the same steps as responding to a storage event, which start with informing your Anthropic account team. A `status.last_checked_at` older than 2 days is also something to tell the account team.

**Anthropic accepts the user profile event types, and you query the profiles.** An endpoint may include `user_profile.enforcement_action_opened` and `user_profile.enforcement_action_resolved` in `enabled_events`, but Anthropic doesn't send them. To learn which profiles are restricted or banned, list them by enforcement status. Absence from all of those lists means that the profile has no open action.